Five kinds of scope are available when Claude builds a marketing report with Anthropic's Marketing plugin: one campaign, one channel (email, social, paid, SEO and so on), the performance of content pieces, a weekly, monthly or quarterly summary across all channels, or a scope the user sets. These are labeled campaign report, channel report, content performance, overall marketing report and custom, and working out which one is needed is the first input of the plugin's `performance-report` skill.